A backend developer sees a line above his Claude Code prompt saying that five edits can be replayed and suggesting the `r` key. He wants to know the full key sequence, and whether a typed command exists as well.

The line belongs to Replay Theater, a mod from the anthropics/claude-code-playground repository that steps through the last turn's file edits. After a turn ends, the replay opens in one of two ways.

The first is the slash command. He types this and presses Enter:

```text
/replay
```

The second goes through the band above the prompt, which needs focus first. He presses `ctrl+x` then `Tab` to focus the band, and then presses `r`. Pressing Enter on the Replay button works in place of `r`. Either way opens the pane of diffs.